An operations lead at an advisory firm is writing a cheat sheet for colleagues. They keep asking when Claude can help them get ready to see a client, and what they should type to start it.

The answer is in the description of the `client-review` skill, part of the `meeting-prep-agent` plugin in Anthropic's `anthropics/financial-services` GitHub repository. The skill is meant for use before three kinds of meeting: quarterly reviews, annual checkups and ad-hoc client meetings. Its description lists five trigger phrases:

- "client review"
- "meeting prep for [client]"
- "quarterly review"
- "prep for [client name]"
- "client meeting"

The bracketed parts stand for the client, so a colleague seeing the Okafors next week could write "meeting prep for the Okafors". The cheat sheet can also note that an unscheduled meeting counts, because ad-hoc meetings are named alongside the quarterly and annual ones.